**Q: Any downsides before I turn on Resumable Messages for all of our long-form jobs?**

There are two to plan for in this beta feature (header `resumption-2026-10-08`).

**Cost.** Every resuming request counts the turn's earlier output as input. A turn that takes four requests counts the first response's output as input three more times. Set a budget or limit for the turn.

**Fewer pause points for some requests.** Requests such as those with a strict tool or an output format pause at fewer points, so they can stop with no resumption token. Your code needs a path for that outcome: when `stop_details` has no `available` token, check `stop_reason` and handle it, and keep any incomplete text in case you must continue without a token.